**Otto Travel is flights and hotels only, correct? Which tools does it expose for searching and booking?**

Not quite: rental cars are covered too. The headline description of Otto Travel in the Claude marketplace mentions business flights and hotels, but the plugin's tool list includes car tools as well. For flights there are three tools, `search_flights`, `query_flights` and `book_flight`. Hotels also have three, `search_hotels`, `get_hotel_rooms` and `book_hotel`. Rental cars have two, `search_cars` and `book_car`. One of the listing's example prompts is a car request: "Otto, get me a midsize rental car at O'Hare Tuesday through Thursday".